Direction decides where an artifact is recorded in an eval built with the claude-api skill. A file the Claude app produced is attached to the turn of the trace that created it. A file the case supplied is recorded at case level instead, and the full viewer (`build-report.mjs`) shows it above the first user turn. An entry for such a file looks like this:

```json
{"kind":"pdf","ref":"baseline/inputs/case_3.pdf","alt":"source doc"}
```

Entries of this form go in the `attachments` array of the `results.jsonl` row.